# Code Review: Moving a Java Service to Claude Opus 5.6

A pull request changes the model id in a service built on the Claude Java SDK and leaves the thinking setup from an older model in place.

```java
MessageCreateParams params = MessageCreateParams.builder()
    .model("claude-opus-5-6")
    .maxTokens(16000L)
    .thinking(ThinkingConfigEnabled.builder().budgetTokens(1024).build())
    .addUserMessage("What is 27 * 453?")
    .build();
```

**Comment 1, blocking.** The `budgetTokens` line sets a fixed thinking budget, and this request will fail with a 400. Budgets no longer exist on Opus 4.7+, Sonnet 5+ or Fable / Mythos 5/5.1/5.2, and they were already deprecated on Opus 4.6 and Sonnet 4.6. Their successor is adaptive thinking, where the model decides how much to reason.

**Comment 2.** You can delete the `.thinking(...)` call altogether. Claude Opus 5.6 always thinks, as do Claude Sonnet 5.6 and Claude Opus 5.5, so leaving it out gives the same result as passing `ThinkingConfigAdaptive`. Please don't substitute `ThinkingConfigDisabled`: these models return a 400 for it whatever the effort.

**Comment 3.** The budget was there to govern depth, and on these three models effort does that job. They start at `medium`, one step under the `high` default of Claude Opus 5, so state the level if you want more.

**Comment 4.** Your follow-up draft called `.effort()` on the params builder. `MessageCreateParams.Builder` has no method by that name. Effort belongs inside `com.anthropic.models.messages.OutputConfig`.

Suggested version:

```java
MessageCreateParams params = MessageCreateParams.builder()
    .model("claude-opus-5-6")
    .maxTokens(16000L)
    .outputConfig(OutputConfig.builder()
        .effort(OutputConfig.Effort.HIGH)
        .build())
    .addUserMessage("What is 27 * 453?")
    .build();
```